**Where to change how Claude behaves in a Slack channel**

Giving Claude standing directions in a Slack channel, adding plugins, or working with what it remembers for the channel are all matters of behavior, not of which accounts Claude holds. Claude Tag handles them through custom instructions, plugins, and channel memory. An admin who wants to adjust any of them should look to those features, because the agent identity that an organization Owner provisions is a separate configuration.